**OTLP headers helper script**

**OTLP headers helper script** is the field in the Enterprise Admin Console for Claude Desktop 3P that takes the path of a script supplying a header for the organization's OpenTelemetry collector. The field holds a single path. To give Windows users a path of their own, set the same field in a permission policy, which is a set of group-specific settings, for the group of Windows users.